Asked about a rare error code, an appliance-repair assistant gets one hit back from the web. Asked about a popular dishwasher, it gets a long list. The developer assumes the long list multiplies the lookup fee and considers steering Claude away from common topics.

With the web search tool on the Claude API, the fee does not depend on how many results arrive. Each search counts as one use, priced at $10 USD per 1,000 searches, so both questions incur the same search charge.

The long list costs more in a different place. Search results count as input tokens while Claude keeps searching within the same turn, and they count again as input tokens in later conversation turns. When the customer follows up about the dishwasher, those earlier results are part of the input. Her cost tracking should watch input tokens, with result counts left out of the fee calculation.